**Is building an index of `tool_use` IDs the only way to apply per-tool rules to outputs?**

*Our senior dev says we have to walk back through the whole transcript.*

No index is needed. In Inference hooks, available only to Claude Enterprise organizations, each `tool_result` block your AI security server receives carries `tool_name`, so a policy can condition on the tool without cross-referencing an earlier `tool_use` block.

```python
if block["type"] == "tool_result":
    name = block.get("tool_name")  # can be null when unknown
    failed = block["is_error"]
    output = block["content"]
```

In this Python snippet, `content` is a single text value with the output's parts joined by newlines, and `is_error` tells you whether the call failed. Plan for a `null` `tool_name`.